Planning a bake-off between models, a developer at a wedding-seating app needs to know who can enter. The app runs on Claude Models on Google Cloud (Google managed), and each candidate must decide for itself when a seating conflict deserves long reasoning.

That ability is adaptive thinking, which needs no token budget. Google managed supports it through the Messages API on 17 models:

| Family | Count | Versions |
| --- | --- | --- |
| Claude Fable | 3 | 5.2, 5.1, 5 |
| Claude Mythos | 3 | 5.2, 5.1, 5 |
| Claude Opus | 6 | 5.6, 5.5, 5, 4.8, 4.7, 4.6 |
| Claude Sonnet | 4 | 5.6, 5.5, 5, 4.6 |
| Claude Haiku | 1 | 5.5 |

For the comparison, send the same requests with `thinking` set to `{"type": "adaptive"}`, then record `thinking_tokens` from the usage, latency, and answer quality.